**What do I need to use Claude Data? Special plan, desktop only?**

You need a paid Claude plan and a data connector. Claude Data, which Anthropic previously called Claude Dashboards, is available on all paid plans, so it isn't limited to one particular paid tier. It isn't desktop only either, since it runs on web, desktop, and mobile. The data connector is a requirement: Claude Data needs one, and Anthropic gives a warehouse or a CRM as examples.